A plant's drawing and its data do not always cover the same machines, and the floor layout contract in Anthropic's claude-for-manufacturing plugin illustrates both mismatches with its Fairview example. When a shape appears on the drawing but has no data, like `Bar saw`, it gets a neutral outline and an entry under *On the plan, not in the data*. When the data holds a machine with no row in the layout, like `HAAS-UMC-01`, its figures still appear in each report, under *Not on the floor plan*.